One click on "close account" in a property-management assistant produced four webhook notifications, and the developer suspects a duplicate-delivery bug. The landlord who left had connected three services.

The count is correct. The app runs on Claude Managed Agents (beta, header `managed-agents-2026-04-01`) and keeps each landlord's third-party credentials in a vault, the collection of credentials for one end user. The button makes a single call:

```
POST /v1/vaults/{id}/archive
```

Archiving a vault cascades to every credential inside it. That yields one `vault.archived` event plus a `vault_credential.archived` event for each of the three credentials.

All of the stored secrets are now purged, so no per-credential cleanup remains. The records are retained for auditing. List calls hide them by default and show them when the request passes `include_archived=true`.